**Claude Opus 5.6 did a third of my migration, wrote a progress note and quit. Last change was adding a token budget. Should I rewrite the prompt or adjust effort?**

Raise the budget first. Task budgets (`output_config.task_budget`, a Messages API beta behind the `task-budgets-2026-03-13` header) show Claude a token countdown for the agentic loop. When the amount is clearly too small for the job, such as 20,000 tokens for a multihour agentic coding task, Claude Opus 5.6 can behave as if refusing. It might decline the task, scope it down aggressively, or stop early with a partial result instead of starting work it cannot complete.

If unexpected refusals or premature stops began after you set the budget, increase `total` before debugging other parameters.